A bank's budgeting coach trims its payload before a second attempt. When Claude refuses, the code strips earlier thinking blocks from the history and drops two unused tool definitions, then sends the slimmer request to another model with the discount token. The retry comes back as a 400 error.

The trimming is the problem. Fallback credit, a beta on the Messages API, redeems the refusal's `fallback_credit_token` only when the retry repeats the refused request's prompt, tools, and thinking blocks exactly. A token that fails returns a 400 by default.

The fix is to hold on to the original prompt, tool list, and thinking blocks and resend them untouched to a permitted fallback model within 5 minutes, with the `fallback-credit-2026-07-01` beta on both calls. When `fallback_has_prefill_claim` is `true`, the retry may also end with the refused content as one assistant message, so that the second model continues it.